**Why the calling workflows are not registered on PyPI**

Neither `publish.yml` nor `auto-release.yml`, the two workflows that start releases of the Claude Agent SDK for Python, requires its own trusted publishing entry. PyPI looks at the workflow running the upload job and not at its caller. The upload is done by a job named `publish` in the `production` environment. If the upload moves out of that environment or into a different workflow, or if its workflow is renamed, PyPI must be updated to match. The workflow that the `claude-agent-sdk` project trusts is `build-and-publish.yml`.